A graduate student's data-cleaning script takes far too long, and she is working on a borrowed library computer where she can't install anything. She has no budget for tools.

Claude.ai fits her case as Anthropic presents it in "Optimize code performance quickly," an article dated October 6, 2025. It describes Claude.ai as a free web interface that runs in any browser with no setup required. She copies the slow function, pastes it in and asks how to make it faster; the article says developers typically paste anything from a few lines to entire functions. Claude analyzes the code structure, identifies inefficient patterns such as nested loops or redundant operations, and returns complexity analysis (how the running time grows as the data grows) along with specific optimization recommendations.